**Halfway through a Managed Agents session I realized Claude also needs a second GitHub repo. Can I attach it now, or unmount the first one?**

Neither is possible on that session. In Claude Managed Agents (beta), a mounted GitHub repository stays attached for as long as the session lives, so the set of repositories is decided when you create it. To add, remove or replace a repository, create a new session whose `resources` array has a `github_repository` entry for each repository you want. On the existing session you can still list the mounted repository resources and rotate their authorization tokens. Repositories are cached, so a new session that uses the same repository as before starts faster.